**Two identical versions showed up under our plugin after a flaky deploy. How could the server not notice it was the same upload?**

The Plugins API had no means of recognizing the repeat. None of its endpoints accepts an `Idempotency-Key`, so when a failed Create a plugin or Create a version request goes out a second time, the same files can be stored twice. The API also cannot delete a single version, which means the duplicate stays in the plugin's version list.

Next time, stop before resending and look at the HTTP status of the failed upload. It is your first indication of whether the files were stored: a `413` says they were not, while most `5xx` responses, or no response at all, leave the question open until you check.